**How to draft the opening of Section 9 with Anthropic's clinical-trial-protocol skill**

These steps follow the Step 4 subskill (`04-protocol-operations.md`) of the clinical-trial-protocol skill in the anthropics/life-sciences repository. It directs Claude to write Section 9, Statistical Considerations, at about 600 lines.

1. **Start from the calculation file.** The results in `waypoints/02_sample_size_calculation.json` are used throughout Section 9, and Section 9.2 (Sample Size Determination) takes its values from that file exactly.

2. **Write the primary hypotheses in Section 9.1.** The null hypothesis (H0) is typically that intervention and control do not differ on the primary endpoint. The alternative (Ha or H1) asserts a difference in a superiority trial, or that the intervention is non-inferior to control in a non-inferiority trial.

3. **State sidedness and alpha.** Two-sided testing is typical for superiority and one-sided testing for non-inferiority. Alpha is 0.05 when two-sided and 0.025 when one-sided.

4. **Handle further endpoints.** When there is more than one primary endpoint, give each its own hypotheses and specify a multiplicity adjustment. When formal testing is planned for key secondary endpoints, state their hypotheses and say whether that testing depends on the primary endpoint reaching significance.

5. **Inflate for dropout in Section 9.2.** Divide the calculated sample size per arm by one minus the expected dropout rate:

```
Adjusted N = N / (1 - dropout rate)
```

The rate comes from the calculation, is typically 15%, and should cite similar trials that show dropout rates. Its stated purpose is to account for participants lost to follow-up, withdrawals and missing data. Report the adjusted size per arm and the total enrollment target.